First code in June 2025, first paying customers by July 2025, and a public launch by October 2025: this was the timeline for a cloud agent product that the makers of the Shortwave email client built from scratch rather than inside their email app. The product is Tasklet, which runs on Claude and lets users describe tasks for agents to reason through.